**A CI job exports the IDs, but the Terraform pins are still unset**

A pipeline can define the Claude organization and workspace IDs in its environment and still leave the Anthropic Terraform provider unpinned. The pins have to be written out in HCL:

```hcl
provider "anthropic" {
  organization_id = "00000000-0000-0000-0000-000000000000"
  workspace_id    = "wrkspc_00000000000000000000000"
}
```

The block is the sole origin of these two arguments. `ANTHROPIC_ORGANIZATION_ID` and `ANTHROPIC_WORKSPACE_ID` describe the credential instead, as do the same-named profile file settings, where `workspace_id` picks the workspace for sign-in.